The header `anthropic-beta: ce-user-management-2026-07-13` is required on some requests in the Admin API's user management beta for Claude Enterprise, which Anthropic announced on July 14, 2026. Requests for groups and for custom roles need it:

```
anthropic-beta: ce-user-management-2026-07-13
```

Requests for members and for invites need no beta header.